**Why a $5 limit can be exceeded several times over**

Picture many agents working at once in a dynamic workflow run (beta) on a self-hosted Claude Managed Agents server when the session's spending limit is reached. Every one of them still completes the model request it is in, which can push the total to several times a small limit. That limit is the session budget, expressed in cents, so a $5 budget has the amount "500". Clients should set it on each session whose agent has workflows.